Building a custom interface for support agents in cobrowse sessions calls for npm integration combined with Bring Your Own PIN (BYOP) mode, where custom PIN codes take the place of auto-generated ones. Embedding Zoom's hosted portal in an iframe does not offer that option, because its UI stays as Zoom provides it. This limit of the iframe approach is stated in the Zoom plugin's get-started guide for the Zoom Cobrowse SDK.